The Support contacts setting is offered on the Claude Enterprise plan, and two roles can configure it: Primary Owners and Owners. The setting decides which members of the organization can open tickets with Anthropic's human support team, so changes to that access are made by someone who holds one of those two roles.